**Q: I'm tired of pasting our brand colors and fonts into Claude every single time I start a presentation. Is there some way to set that up once?**

Yes, the Design systems template for Claude artifacts is meant for this. You capture your colors, fonts and components a single time, and Claude then applies them to new decks and designs. It pairs with the Slides template, whose decks can be restyled with a design system, and with work from the Design template.

Design systems is one of the starting points offered when you create an artifact. On Claude Team and Enterprise plans, an admin makes it available by turning it on under Templates in Organization settings > Artifacts.